# Questions and Answers About Cloze MCP

**Where does Cloze MCP appear, and what is it for?**
It appears in the Claude Marketplace as the listing for Cloze Relationship Management. The software that it describes is called the Cloze MCP Server.

**Does the server only give access to data?**
According to its listing, it does more than that. The listing says that the Cloze MCP Server allows users both to access their Cloze data securely and to take action.

**Which of the server's tools have "person" in their names?**
Tools are the named operations that the server makes available, and seven of them start with `person_`. They are `person_add`, `person_change`, `person_count`, `person_find`, `person_find_steps`, `person_tags` and `person_views`.

**Are `person_find` and `person_find_steps` the same tool?**
No. The Cloze MCP listing shows them as two separate entries, and each counts toward the seven person tools.

**Is every tool named for a person or a project?**
No. Alongside its person tools and its matching set of project tools, the Cloze MCP Server offers six others:

- `about_me`
- `add_note`
- `add_todo`
- `full_content`
- `save_draft`
- `timeline`

**How many of those six begin with the same word?**
Two do. Both `add_note` and `add_todo` start with `add_`, while the other four names each open differently.